**Q: A friend told me I could text Claude from my phone and it would do things on my computer. I think it was called Dispatch. How do I turn it on?**

You can't turn it on anymore, because Dispatch has been retired. It was a limited beta feature in Claude Cowork that did what your friend described: you messaged Claude from your phone, and Claude carried out the work on your computer. For similar work now, look at the new version of projects (beta, rolling out gradually) or Cowork in the cloud. Neither one matches Dispatch feature for feature.